**Q: Why do most of the OAuth scopes in my Anthropic role's connector permissions look like hashes instead of the scope strings I know?**

The server encodes them. In the `anthropic_rbac_role_permissions` data source of the Anthropic Terraform provider (public beta), `connector_scope.scope` is the OAuth scope that a permission names, which the role may receive when tokens are minted for the connector. It follows the same encoding rule as `tool_name`, the published name of a connector tool. A scope that contains characters outside `[a-zA-Z0-9_-]`, or that collides with a reserved form, appears server-encoded in a stable `{prefix}_{32-hex}` form. OAuth scopes routinely contain `:` and `/`, both of which fall outside that character set, so most scopes appear encoded.